**Enforcing settings when you host the cloud environment yourself**

Ngozi is a platform engineer whose team runs Claude Code cloud sessions in a self-hosted environment and builds the runner image for it. She has read that a managed settings file on an employee's device doesn't reach cloud sessions, and she wonders whether file-based policy is therefore unavailable to her.

It is available. A self-hosted environment reads the managed settings file contained in its runner image, in addition to the organization's server-managed settings that reach cloud sessions they cover. Managed settings are the ones an organization enforces for the people it deploys them to. Ngozi can include the file when she builds the image.

Placing the file in the image doesn't guarantee that it applies. Claude Code has rules for combining managed sources, and those rules decide when the runner image's file takes effect, so she should check them against the other managed sources her organization uses.